Financial Datasets, a stock market data plugin for Claude, includes six tools named for financial statements and metrics. Its Claude marketplace listing gives them as:

```
get_balance_sheet
get_income_statement
get_cash_flow_statement
get_segmented_financials
get_financial_metrics
get_financial_metrics_snapshot
```

The first three are named for the balance sheet, the income statement and the cash flow statement. The fourth is named for segmented financials, and the last two for financial metrics. These six are among the 24 tools shown on the listing.